**Spotting webhook changes and secret rotation in Claude Code Security**

Rotating the HMAC signing secret of a Claude Code Security webhook has a dedicated entry in the compliance activity feed: `claude_code_security_webhook_secret_updated`. The outbound webhooks themselves are tracked by three other types. A new webhook is logged as `claude_code_security_webhook_created`, a change to one as `claude_code_security_webhook_updated`, and a removal as `claude_code_security_webhook_deleted`. The feed comes from the Compliance API endpoint `GET /v1/compliance/activities`, where `activity_types[]` narrows results by type.